Before assuming that a given Claude model's output is marked, a team should confirm that both the model and the platform it runs on are covered. Only supported models and platforms put the mark into generated text, and the list of them appears in Anthropic's support article titled "How Claude marks AI-generated content." The mark in question is called Anthropic's text watermark.